# Troubleshooting: the Claude Code advisor isn't available in a session

**Symptom:** an advisor is configured in Claude Code, yet the session gets no consultations. The advisor is a deprecated tool through which the main model consults a second, typically stronger model. Check each requirement in turn.

**1. Provider.** The advisor works on the Anthropic API, Claude Platform on AWS, and Claude Models on Google Cloud (Anthropic managed). The last two need Claude Code v2.1.300 or later. Amazon Bedrock, Google Cloud's Agent Platform, and Microsoft Foundry don't offer it.

**2. Gateway.** If `ANTHROPIC_BASE_URL` points Claude Code at an LLM gateway, the advisor's availability depends on that gateway forwarding the request intact to the Anthropic API.

**3. Main model.** Only these main models can call an advisor: Fable, Opus 4.6 or later, Sonnet 4.6 or later, Haiku 4.5, and Haiku 5.5. The advisor must also rank at or above the main model, or Claude Code doesn't attach it.

**4. Feature flag.** The advisor needs a feature flag fetched from Anthropic, except on Claude Platform on AWS and Claude Models on Google Cloud (Anthropic managed). A variable that turns fetching off, such as `DISABLE_TELEMETRY`, leaves the session without the flag. To use the advisor on the Anthropic API anyway, set this variable, which requires Claude Code v2.1.353 or later, and restart Claude Code:

```bash
export CLAUDE_CODE_ENABLE_DEPRECATED_ADVISOR=1
```

**5. Date.** The advisor turns off on January 5, 2027 UTC for Claude subscriptions and Anthropic Console accounts, and on January 20, 2027 UTC for Enterprise organizations billed through AWS Marketplace. The January 20 date also applies to the two supported cloud platforms with v2.1.353 or later. The same variable keeps the advisor usable after it turns off.